**Am I right that the Dario and Daniela Amodei session was the opening keynote at Code with Claude San Francisco?**

No, those were two separate sessions at the May 6, 2026 event. The opening keynote at Code with Claude San Francisco was given by six Anthropic staff: Ami Vora, Dianne Penn, Angela Jiang, Katelyn Lesse, Cat Wu and Boris Cherny. Dario Amodei and Daniela Amodei appeared in their own session, titled "A conversation with Dario Amodei & Daniela Amodei." Anthropic's Ami Vora took part in that conversation too, so Vora is listed on both the keynote and the Amodei session.